On an online course platform, the lead agent keeps sending quiz-writing jobs to the helper meant for cleaning subtitles. Both helpers have careful system prompts, but their descriptions read only "helper for course content".

In a Claude Managed Agents multiagent session (beta), the coordinator decides whom to spawn from the `name` and `description` of each entry on its roster, the list of agents it may delegate to. Those two fields are therefore written with the coordinator as the reader: what the agent is good at, and what to hand it. With the Python SDK:

```python
quiz_writer = client.beta.agents.create(
    name="Quiz writer",
    description="Writes multiple-choice quizzes. Give it a lesson transcript path and the number of questions; it reports the path of the quiz file.",
    model="claude-sonnet-5-6",
    system="Write a quiz from the transcript you are given and report the file path.",
    tools=[{"type": "agent_toolset_20260401",
            "default_config": {"permission_policy": {"type": "auto"}}}],
)
```

Each name must also be unique across the roster.